To decide whether a 429 means "too fast" or "out of monthly allowance", a comic-book shop's catalog writer searches the error text for the words "usage limits". The check feels fragile, and it is.

On the Claude Messages API, a rate limit and the monthly spend cap both return 429 with type `rate_limit_error`. The spend-cap response adds a field meant for code: `error.details.error_code` equal to `enforced_spend_limit_reached`.

```python
# body is the parsed JSON of the 429 response
code = body["error"].get("details", {}).get("error_code")
spend_cap = code == "enforced_spend_limit_reached"
```

This test does not carry over everywhere. Other APIs that return the same 429, Claude Managed Agents among them, leave the code out. There the `message` is the only difference between the two causes, and code should not match on it. Limiting retries after any 429 keeps the app safe in that case.